January 22, 2027 is the Claude API retirement date that Anthropic announced on November 23, 2026, and the two replacements named for it are `claude-opus-5-6` and `claude-opus-5-5`. The model leaving service is Claude Opus 4.5. A developer who finds `claude-opus-4-5-20251101` in application code needs to switch to one of those two IDs before the deadline, because a retired model stops accepting requests.